At a veterinary clinic, the booking form has a field where staff choose a breed from a very long list, and scrolling is slow. Olumide, the developer, wants a drop-down that people can type into and that can load its items asynchronously. The DevExpress Blazor Components plugin for Claude has a skill for it: devexpress-blazor-combobox. This skill builds and configures the DevExpress Blazor ComboBox, called DxComboBox, a drop-down/select editor for Blazor Server, WebAssembly and Hybrid apps. Its description says to use it for data binding, either sync or async, and for searching and filtering. Async binding answers Olumide's loading question, and searching and filtering answer the long-list problem, whether the clinic's app runs as Server, WebAssembly or Hybrid.